**Do I start the job first and reply when it's done, or reply twice?**

Reply twice. Async tools on the Claude Messages API follow this order on supported models such as Claude Haiku 5.5:

1. Claude requests the slow tool with a `tool_use` block.
2. Your app starts the work and immediately returns a `tool_result` with `status: "running"`.
3. The conversation continues. Claude may make other calls or reply to the user, and then it waits or ends its turn.
4. When the tool produces its output, your app sends a second `tool_result` for the same call with the outcome.
5. Claude answers.

Holding your only reply until the job finishes is the ordinary pattern, which stops the conversation for as long as the tool runs.